**Integrated terminal availability by session type**

The integrated terminal, the pane for running commands in Claude Desktop's Code tab, is available in local sessions and SSH sessions. Two cases can leave it unavailable: some WSL sessions, and some SSH sessions on a Windows remote machine. For an SSH session on a Windows remote machine that has no terminal, ask Claude to run your commands, or use `ssh` in your own terminal.